**We plan to route our Claude Code cloud sessions to a self-hosted environment. Anthropic still takes care of network filtering and the GitHub token, doesn't it?**

No, those duties move to you. Cloud sessions that your organization routes to a self-hosted environment run on infrastructure you provision instead of in an Anthropic-managed virtual machine. Your deployment is then responsible for three things: isolation, egress control, and git credentials.

The protections you have in mind describe the default setup. There, a session runs in an isolated VM that Anthropic manages, a network proxy enforces a default allowlist, and a second proxy holds the GitHub token outside the sandbox. Plan how your own deployment will handle each of those areas.